**How to bring a Working Group proposal to formal review in MCP**

These steps follow SEP-3398, the Model Context Protocol (MCP) release cycle proposal accepted on 2026-10-14. They cover a SEP (a numbered MCP proposal) sponsored by a Working Group (WG).

1. **Develop it in the open.** Write the proposal in a repository or fork that the WG designates and that the public can read. There is no need to wait for a particular phase, because WGs draft, prototype, collect community feedback and run internal reviews across the whole release cycle. If the specification change is meant for a later release, leave it in a proposal branch or PR until the current release has been published.
2. **Get WG approval.** Use the existing WG decision-making process. The WG lead records the decision along with any concerns that remain unresolved.
3. **Open the canonical SEP PR.** This PR lives in the main MCP repository and must exist before the SEP is submitted to the queue for formal review. Give the proposal a placeholder number until the PR supplies the real one, as SEP-1850 describes.
4. **Document the trail.** Link the PR to the WG review and approval, and record in it the WG's decision and the consultation with other affected WGs.
5. **Fill in the Sponsor field.** Name the Maintainer or Core Maintainer who acts on the WG's behalf. This person looks after status, labels and implementation tracking, and a qualified WG lead may take the role.
6. **Submit.** The WG lead sends the ready SEP to the SEP review queue at https://voting.modelcontextprotocol.io/p/seps.